`allowed_hosts` is an optional array of strings in the `limited` network policy of a Claude API cloud environment (beta, created with `POST /v1/environments`). Each entry is a domain that the environment's container can reach. The field exists only when `networking.type` is `"limited"`; the `"unrestricted"` policy has no such list. Two sibling flags, `allow_mcp_servers` and `allow_package_managers`, permit access beyond the domains listed here.

```json
"networking": {
  "type": "limited",
  "allowed_hosts": ["api.example.com"]
}
```